A small game studio's lead programmer, Tomasz, wants teammates to be able to mention the assistant in an issue or a pull request and get a response. He would rather not design a workflow of his own. While browsing Anthropic's repositories he lands on the Claude Code Base Action and wonders whether it is the right place to start.

The Claude Code Base Action README sends him elsewhere. For simply tagging @claude in issues and pull requests out of the box, it points to the Claude Code action and GitHub app at `anthropics/claude-code-action`. The base action, `anthropics/claude-code-base-action`, has a different job: it runs Claude Code within GitHub Actions workflows so that developers can build custom workflows on top of it. Since Tomasz only wants @claude mentions to work, `anthropics/claude-code-action` is the one that fits.